# Questions and answers: credentials and Claude Code's sign-in errors

**Can a session that uses an API key see the expired-profile error?**
No. That error belongs to Anthropic credential profiles, which hold a saved login. The profile may be selected with `ANTHROPIC_PROFILE`, discovered as the active one in the Anthropic configuration directory, or written by Claude Code after a sign-in without an API key. API-key sessions, bearer-token sessions such as those using `ANTHROPIC_AUTH_TOKEN`, and third-party provider sessions never show it.

**Why does that error have two openings?**
They reveal how Claude Code found the profile. Selection through `ANTHROPIC_PROFILE` gives `Anthropic profile login expired`. Discovery in the configuration directory, with auth mode `user_oauth`, gives `Login expired`; run `/login` there, since a working login takes precedence over the discovered profile and switches authentication to your claude.ai account.

**When does a machine demand the Cloud gateway sign-in?**
It does so when an administrator's managed settings set `forceLoginGatewayUrl` or set `forceLoginMethod` to `"gateway"`. Sessions then need the Claude apps gateway sign-in, unless a cloud provider is selected with a variable such as `CLAUDE_CODE_USE_BEDROCK`.

**Claude Code exited with `Administrator policy requires a Cloud gateway sign-in on this machine`. What gets removed?**
On v2.1.284 or later, the message identifies the configured credential, its location, and the removal step. For a shell `ANTHROPIC_API_KEY`, unset it or use a shell without it, run `claude`, and sign in with `/login`.

**My proxy setup shows `Not signed in to the Cloud gateway — run /login.` with no administrator policy. Why?**
On v2.1.265, a regression did this in some LLM-gateway and proxy configurations using an API key, `apiKeyHelper`, or custom headers. Update to v2.1.266 or later; no configuration edit is needed.